**Q: How many entries do I put in `tools` to get screenshots, clicking, typing and zooming for Claude's computer use?**

One. The computer use tool is an Anthropic-defined client toolset, and the single entry `{"type": "computer_toolset_20260801"}` gives Claude 17 member tools, among them `screenshot`, `left_click`, `type` and `zoom`. With the Python SDK:

```python
import anthropic

client = anthropic.Anthropic()

response = client.messages.create(
    model="claude-opus-5-6",
    max_tokens=1024,
    tools=[{"type": "computer_toolset_20260801"}],
    messages=[{"role": "user", "content": "Open the calculator app."}],
)
```

"Client" describes who executes the actions. Anthropic defines the member tools, but your application runs every call Claude makes, in an environment under your control, and sends the results back. This request on Claude Opus 5.6 needs no beta header.